Putting credentials inside the inference base URL is enough to make an Admin API write of the Claude Desktop Enterprise Admin Console configuration fail. The `desktop_config` endpoint checks this URL, which lives at `config.inference.baseUrl` in the JSON document, and responds with `400` when it finds embedded credentials. The whole write is discarded, including any unrelated edits in the same document, so the previously saved configuration remains the current one.